**Q: After my Binder Gauntlet run there's a `jobs/` folder full of scripts and logs. Is that scratch I can delete?**

Don't delete it. Anthropic's Binder Gauntlet guide, which covers the binder-gauntlet skill in anthropics/life-sciences, says to keep those files with the outputs. The `jobs/` folder holds every script Claude wrote for a GPU step, each with its log. If the run used Kubernetes, the folder also includes the manifest Claude applied. Taken together with the session transcript, these files are the record of what ran. They exist because the guide's design brief tells Claude to "keep every script you write under jobs/ with its log".